A user profile identifies a platform's end customer to Anthropic when the platform, a company reselling or building on Claude for its own customers, serves them through Amazon Bedrock. If that end customer doesn't use Enterprise Frontier Safeguards (EFS), the platform creates the profile without the attestation. Requests for this customer then carry only the user profile ID and name no Bedrock project. In the Messages and `InvokeModel` APIs, `user_profile_id` goes in the request body.